# Five environment variables from the early Claude Code 2.1 releases

Claude Code, Anthropic's coding tool that runs in the terminal, reads environment variables that adjust its behavior. Five of them arrived between January 7 and January 12, 2026, each for a different need.

| Variable | Added in | Purpose at release |
|---|---|---|
| `IS_DEMO` | 2.1.0 (January 7, 2026) | Hid email and organization from the UI |
| `CLAUDE_CODE_FILE_READ_MAX_OUTPUT_TOKENS` | 2.1.0 (January 7, 2026) | Overrode the default file read token limit |
| `FORCE_AUTOUPDATE_PLUGINS` | 2.1.2 (January 9, 2026) | Allowed plugin autoupdate with the main auto-updater disabled |
| `CLAUDE_CODE_DISABLE_BACKGROUND_TASKS` | 2.1.4 (January 11, 2026) | Disabled all background task functionality |
| `CLAUDE_CODE_TMPDIR` | 2.1.5 (January 12, 2026) | Overrode the temp directory for internal temp files |

`IS_DEMO` was aimed at people who stream or record their sessions. The file read variable concerned how many tokens a file read could return. `FORCE_AUTOUPDATE_PLUGINS` separated two kinds of update, so plugins could keep updating on a machine where the main auto-updater had been switched off.

The background task variable was broad. It covered auto-backgrounding, in which work moves to the background without a keypress, and it also covered the Ctrl+B shortcut. `CLAUDE_CODE_TMPDIR` served environments with custom temp directory requirements, and it applied to the temp files that Claude Code uses internally.

Because each variable first shipped in a specific release, running `claude --version` shows whether an installation is recent enough to include it.